A computer science student is starting a capstone project, a bot that attends Zoom study sessions from a Linux box in the lab. She has her compiler ready but does not know where the headers and libraries come from or what file to look for.

The Zoom Meeting SDK for Linux is downloaded from the Zoom Marketplace at marketplace.zoom.us. It comes as an archive whose name follows this pattern, with `{version}` standing in for the version she downloads:

```
zoom-meeting-sdk-linux_x86_64-{version}.tar
```

After downloading, she extracts the archive. This is the first step of the quick start in the Linux Meeting SDK guide of the Zoom plugin for Claude. The next step in that guide is copying the SDK files, such as the headers in `h/`, the `lib*.so` libraries and the `qt_libs` folder, into a demo project.